The `/deadlines` skill in Anthropic's legal-clinic plugin (claude-for-legal repository) runs a pre-add check. If an entry with the same case_id, type and due_date already exists, it flags the new one as a likely duplicate and asks before adding it. Three sibling skills feed it: when `/client-intake`, `/draft` or `/status` surface a deadline in their output, they should hand off to `/deadlines` with pre-populated fields, and the student confirms and adds the entry.